**Worked example: planning and pricing a Sora 2 ad in QuickDesign**

Suppose a user asks for a spoken ad made with Sora 2 Image-to-Video, which QuickDesign identifies as `sora2-i2v`, and suggests a length of 9 seconds. That length is not available. According to the QuickDesign skill, Sora 2 accepts only the discrete durations 4, 8 and 12 seconds, so requests for 5, 6 or 9 seconds have to be moved onto that grid. Here the realistic choices are 8 or 12 seconds.

Cost is looked up by duration instead of being charged per second:

| Duration | Credits | Credits per second |
|---|---|---|
| 4 s | 40 | 10 |
| 8 s | 65 | about 8.1 |
| 12 s | 95 | about 7.9 |

The skill describes this as cheaper per second than Seedance 2.0 R2V (reference-to-video) at 1080p. The QuickDesign CLI confirms the live price of the 8-second option and shows the model's registry entry, where aspect ratios and resolutions are listed:

```bash
quickdesign cost sora2-i2v -d 8
quickdesign video models | jq '.data[] | select(.slug=="sora2-i2v")'
```

The user then mentions wanting a second segment later, spoken by the same voice. Sora 2 creates a fresh voice on every call, so a follow-up cannot lock the first clip's voice. The skill allows three outcomes: make the follow-up a standalone clip with no expectation of continuity, generate the material as one longer Sora call, or switch to Seedance R2V. If both parts fit within 12 seconds, the single call costs 95 credits.